To learn which piece of customer data an Anthropic employee accessed, an organization needs the kind of resource and the identifier it already knows that resource by. A Messages API request, for instance, shows up with the kind "message" and a tagged ID like "msg_01HX...". In the Claude API's compliance activity feed (`GET /v1/compliance/activities`), these two values are the `type` and `id` strings inside the `resource_details` object of an `anthropic_access` activity. Parsing code should tolerate unfamiliar `type` values, since further kinds are coming, and it should expect that certain records identify no resource.